Suppose you sign in with `ant auth login --profile staging`, using the Anthropic CLI, and want to find what was written to disk. Tokens land in `credentials/staging.json`, while settings go to `configs/staging.json`. On Windows the parent folder defaults to `%APPDATA%\Anthropic`. A Mac or Linux machine defaults to `~/.config/anthropic/`, though `ant` switches to `$XDG_CONFIG_HOME/anthropic` there if `XDG_CONFIG_HOME` is set. The environment variable that names this parent folder is `ANTHROPIC_CONFIG_DIR`.